**Q: What should I go through before releasing a Claude Code slash command, and what counts as the basics?**

The plugin-dev command-development skill in anthropics/claude-plugins-official gives a pre-release testing checklist with six categories: Structure, Functionality, Edge Cases, Integration, Quality and Distribution. The first two hold the basic checks.

Structure is about the file itself. It must be in the correct location, have the `.md` extension, contain valid YAML frontmatter (the settings block between `---` markers) if frontmatter is present, and use correct Markdown syntax.

Functionality is about behaviour. The command appears in `/help`, its description is clear, and it executes without errors. Arguments work as expected, file references work, and bash execution works if the command uses it.